**Finding the rule behind a blocked Cowork tool call**

A value like `"data_exfiltration"` in Cowork's OpenTelemetry data identifies the built-in rule cited by the classifier of Auto mode (**Automatically approve** in Cowork) when it blocked a call. Receiving this value takes Claude Desktop 3.1623.0 or later, and `toolDetails` must be among the categories in content capture, which determines the content that events include besides metadata. Team and Enterprise organizations read it from the `classifier_category` attribute of the `tool_decision` event.